**I dragged my morning digest widget to Remove on my Android home screen, so it's deleted and its task is off, correct?**

No on both counts. For a widget Claude made in the Claude app for Android (beta, on Pro, Max and Ultra plans), dragging it to Remove only takes it off the home screen. The widget still exists, and its scheduled task, the recurring job that supplies its content, keeps running. Each run counts toward your usage limits. To stop the task, delete it under Scheduled. To get rid of the widget itself, open its page, tap the menu at the top and tap "Delete widget," which usually removes the task too and can't be undone.